**Q: If Claude pulls something off the web, can I tell where it came from?**

You can. In the March 20, 2025 announcement of web search, which launched with Claude 3.7 Sonnet, Anthropic said that whenever Claude incorporates information from the web into a response, it provides direct citations. A citation here is a reference to the web source behind the information. Anthropic gave the purpose as letting users easily fact-check the sources Claude relied on. The announcement summarized the feature as delivering "up-to-date, cited information in conversational responses."